Claude Opus 4.7 is a legacy model on Claude Platform. Its lifecycle status is listed as "Active (legacy)", which means developers can still send requests to it, but it no longer holds the position of the current Opus model. That position belongs to Claude Opus 5.6, and Anthropic advises anyone using Opus 4.7 to consider migrating to Opus 5.6. A migration guide describes what changes when moving from Claude Opus 4.7 to Claude Opus 5.6.